**I assumed vault credentials were frozen once created, so rotating a secret means deleting and recreating. Is that right?**

Only partly. On a vault credential in Claude Managed Agents (beta), some fields can be updated in place, and the secret is among them, so rotation doesn't call for a new credential.

| Can be updated | Immutable |
|---|---|
| Secret values | `mcp_server_url` |
| `display_name` | `secret_name` |
| `injection_location` (environment-variable credentials only) | `token_endpoint` |
| | `client_id` |

`injection_location` is the setting that controls whether the secret is substituted into request headers, request bodies, or both. To change any of the four immutable fields, archive the credential and create a new one with the value you want.